**What environment variables should I have ready for an app that runs inside Zoom meetings?**

Four of them, according to the in-meeting apps guide in the partner-built Zoom plugin from the anthropics/knowledge-work-plugins repository: `ZOOM_APP_CLIENT_ID`, `ZOOM_APP_CLIENT_SECRET`, `ZOOM_APP_REDIRECT_URI` and `SESSION_SECRET`. The first three carry the `ZOOM_APP_` prefix and cover the app's Marketplace credentials and its redirect address. The fourth, `SESSION_SECRET`, has no such prefix and holds a random string for signing cookies. The guide gives this set for Zoom Apps, meaning apps such as polls, games and collaboration tools that appear inside the Zoom meeting interface.